Provisioning a cloud environment for Claude Managed Agents from Go takes a name and a cloud configuration. The configuration is an `anthropic.BetaCloudConfigParams` pointer placed in the `OfCloud` field of `anthropic.BetaEnvironmentNewParamsConfigUnion`. Two values come back, the environment and an error, and a successful result has an ID shaped like `env_...`. The Anthropic Go SDK method that does this is `client.Beta.Environments.New`.

```go
// cloud is a *anthropic.BetaCloudConfigParams built earlier
cfg := anthropic.BetaEnvironmentNewParamsConfigUnion{OfCloud: cloud}

environment, err := client.Beta.Environments.New(ctx, anthropic.BetaEnvironmentNewParams{
    Name:   "my-dev-env",
    Config: cfg,
})
if err != nil {
    panic(err)
}
fmt.Println(environment.ID)
```